`uv run main.py` starts the MCP (Model Context Protocol) chatbot from Claude Academy's course "Building with the Claude API" when the project uses UV, which is the recommended option. With standard Python, the equivalent command is `python main.py`. Either one is run in a terminal from the project directory. A chat prompt appears when the application has started successfully.

```bash
# If using UV (recommended)
uv run main.py

# If using standard Python
python main.py
```